**Q: Does `eager_input_streaming` work on Anthropic's text editor or bash tools, or just mine? And what's the difference between true and false?**

In the Claude API, `eager_input_streaming` is available on user-defined tools only. Anthropic-provided tools, whether client tools such as text editor and bash or server tools such as web search, are outside its scope.

The property is set per tool definition and chooses how that tool's input is streamed. `true` enables fine-grained input streaming, and `false` keeps standard buffered streaming.

```json
"eager_input_streaming": true
```

Because the setting lives on each definition, one custom tool in your `tools` array can use fine-grained streaming while another stays buffered.